A paralegal opens a workbook from a contract review and sees four tabs along the bottom. He wants to know which one to start with and what the others are for. The file follows the Excel Output Spec of the tabular-review skill in Anthropic's corporate-legal plugin (GitHub repository anthropics/claude-for-legal), which defines four sheets.

Sheet 1, `Review`, is the main grid, with one row per document. Sheet 2, `Flags`, is the verification work queue, listing each cell marked `unclear` or `needs_review`. Sheet 3, `_schema`, holds the column definitions, so a reader can see what was asked. Sheet 4, `_summary`, holds counts and reminders, including the document count, the run date and the verification reminder text. For checking doubtful answers, `Flags` is the sheet built for his task.